**Q: Lots of candidate examples, limited patience. Which ones should go in my Claude prompt?**

Pick with two criteria in mind. First, choose representative examples that cover your most important use cases, so the input/output pairs reflect the work you mainly need Claude to do. Second, include corner cases, the inputs that might trip up the model.

For a prompt that labels tweets as positive or negative, that would mean examples typical of the tweets you care most about, plus a sarcastic one. "Oh yeah, I really needed a flight delay tonight! Excellent!" paired with the output "Negative" is a useful corner case, because its wording sounds positive while its meaning is the opposite.